`github.com/anthropics/anthropic-sdk-go/v2/packages/param` is the Claude Go SDK package that provides `param.Null[string]()`, an explicit null. Prompt cache diagnostics need it on the first turn of a conversation, where `PreviousMessageID` must be null and an empty `anthropic.DiagnosticsParam{}` would send nothing at all.

```go
import "github.com/anthropics/anthropic-sdk-go/v2/packages/param"

first := anthropic.DiagnosticsParam{PreviousMessageID: param.Null[string]()}
```

The resulting value goes in the `Diagnostics` field of the Claude API request.